**Strict tool use, structured outputs and prompting as stand-ins for forced calls**

Strict tool use keeps tool inputs schema-valid, and structured outputs put the response itself in a fixed JSON shape. Each can replace a forced tool call on Claude models that reject `tool_choice` types `any` and `tool`. A third option steers Claude toward a tool: ask for it in a `user` message, then check that Claude called it. All three pair with this Claude API setting:

```json
{
  "tool_choice": {"type": "auto"}
}
```